An accounting assistant generates a quarterly ledger report through a slow custom tool. Once the report is delivered, the developer's code tidies up by removing the pausing tool from later requests, reasoning that nothing is pending anymore.

That cleanup breaks a rule of async tools on the Messages API, available on Claude Opus 4.8 and newer models. A running result is a `tool_result` block with `status: "running"`, and a late result is a further `tool_result` for the same call, sent afterward. Whenever a request's `messages` hold either kind, `tools` must have an entry for the wait tool. The rule looks at the conversation's contents, so it still applies after every call has ended.

The report's results remain in the history, so follow-up questions about the ledger need this entry too:

```json
{ "type": "wait_20261101", "name": "wait", "max_wait_seconds": 600 }
```